**`openid` and `email` at personal account sign-in**

`openid` and `email` are requested during sign-in when a personal Microsoft account connects to Claude's Microsoft 365 connector. They come in addition to the Microsoft Graph permissions that personal accounts request, such as `Mail.Read` and `Calendars.Read`. As a result, Claude receives the account's email address. This sign-in is for accounts such as Outlook.com, Hotmail, Live, or MSN on Free, Pro, Max, and Ultra plans.